A usage spike surprised the developer of a board-game rules assistant. He had limited how many helpers his agent could request at once, yet a long session kept asking for another round, and another.

He was running Anthropic's Python orchestration mode example for the Claude API on `claude-opus-5-6`. Its Workflow tool launches parallel subagents, and its queue limit applies to a single call:

```python
subtasks = all_subtasks[:MAX_TOTAL_SUBTASKS]
```

`MAX_CONCURRENT` only bounds how many run simultaneously. Neither constant counts across calls, and each result also gets its own verification subagent.

A production harness typically adds budget enforcement. It tracks the total number of subagents launched over the whole session, not just per Workflow call, and refuses to go past a hard cap. That keeps a runaway plan from exhausting the quota, which matters because fan-out multiplies token usage.